`stop_reason: requires_action` marks a Claude Managed Agents session that is idle and blocked on `user.custom_tool_result` or `user.tool_confirmation`. In that state, a `system.message` event, which appends system context, is accepted only when it trails a tool result event in the same request. Sent on its own, or alongside a `user.message`, it is rejected until the pending tool events are resolved. Async tools are the exception, since with them it can also follow a `user.message` in the same request.